# Code review: prompt construction for report questions

**Change under review.** The feature answers questions about a lengthy financial report with Claude. The submitted template pastes the full report into every prompt:

```
<user_question>
What risk factors does this company have?
</user_question>

<financial_document>
[full text of the 800-page report]
</financial_document>
```

**Comment 1: quality.** Extremely long prompts make Claude less effective. With this much information to sift through, performance degrades, even though the report contains the answer.

**Comment 2: cost and speed.** Each question resends the whole report, and larger prompts are both more expensive and slower to process. Smaller prompts would be faster and cheaper.

**Suggested revision.** Consider Retrieval Augmented Generation (RAG), which splits the report into smaller pieces called chunks and retrieves only the relevant ones. For this question about company risks, the system would pull the "Risk Factors" chunk. The tags stay the same and only their contents change:

```
<user_question>
What risk factors does this company have?
</user_question>

<financial_document>
[Risk Factors chunk only]
</financial_document>
```

**Comment 3: scope.** This suggestion is not a rule for every feature. Placing everything in one prompt sometimes works fine. RAG requires implementing chunking, search and retrieval, and that overhead needs to make sense for the application at hand. Please weigh it against the quality, cost and speed concerns above and record the reasoning in the change description.